A real estate platform's MCP gateway fronts a maps tool, a listings tool and a calendar tool. To save effort, the developer plans to copy each incoming request's headers, token included, straight through to whichever tool is called.

That shortcut is wrong for agent identity tokens from self-hosted Claude Managed Agents. Such a token is a short-lived JWT that the server signs to name an agent, issued for one audience, here the gateway. Whoever holds it can act as the agent at that audience until it expires, so forwarding it would give each tool's operator that ability.

Have the gateway verify the token, apply its access rule for the `agent_id` claim, and then call each tool with its own credential. The token is never passed on. The header to hold back is `Authorization` for entries using `auth`, and `Agent-Identity-Token` for entries using `agent_token_header`.